**How to direct effort on AI agents, following the 2026 State of AI Agents Report**

Alongside its survey results, Anthropic's 2026 State of AI Agents Report offers arguments about where investment in agents pays off. The steps below restate those arguments, which are the report's interpretations and not measured results.

1. **Apply coding agents across the whole development process.** The report argues that full integration compounds gains, so that a possible 10–15% improvement in coding speed turns into meaningful acceleration of entire project timelines.

2. **Spend less time hunting for one ideal use case.** Organizations reported time gains at near-even rates across development activities. The report takes this to mean that systematic adoption counts for more than picking the "right" use case.

3. **Build expertise and best practices early.** Some organizations trust coding agents to lead development, and others use them to assist. The report sees significant upside in that split for early investors in expertise. It says strategic adopters are accelerating delivery timelines, optimizing engineering resources and freeing developers for higher-value architectural and problem-solving work.

4. **Use pre-built agents where they work well.** Off-the-shelf agents get teams running quickly, although the report warns that they often lack the customization that specific workflows or proprietary systems require.

5. **Reserve custom development for real advantage.** A fully custom build brings control and differentiation at the price of significant engineering investment. Most organizations, the report says, commit development resources only where customization creates meaningful advantage, which explains why a hybrid of buying and building dominates.